**Q: I had the impression that lemlist's plugin for Claude only has tools for looking up campaigns, with nothing for making a new one. Is that the case?**

No, one of the campaign tools is named for creating. The lemlist plugin's listing in the Claude marketplace names three campaign-related tools: `create_campaign_with_sequence`, `get_campaign_details` and `get_campaign_sequences`. The first begins with `create_`, while the other two begin with `get_`. These three are among the ten tools shown on the claude.com page. The listing's description of the plugin also mentions campaigns first, saying that it lets users "Manage lemlist campaigns, search leads, analyze performance - all through natural conversation."